A developer building a trip-planning assistant logs a raw reply from Claude and finds two requests for her functions in it: one for flight status and one for hotel availability. She wonders whether something has been duplicated.

Nothing is wrong. This is parallel tool use in the Messages API, where one Claude response holds several `tool_use` blocks. A `tool_use` block is Claude's request to run one tool. The response's `stop_reason` is `tool_use`, and each block carries its own `id`:

```json
{
  "role": "assistant",
  "stop_reason": "tool_use",
  "content": [
    {"type": "tool_use", "id": "toolu_01", "name": "get_flight_status",
     "input": {"flight": "RX204"}},
    {"type": "tool_use", "id": "toolu_02", "name": "get_hotel_rooms",
     "input": {"city": "Lisbon"}}
  ]
}
```

Her code should treat each block as a separate tool call, run it, and send back a result labelled with that block's `id`.